**Annotated Quotations: What Four Claude Customers Emphasized**

Customer statements on Anthropic's Claude enterprise solutions page return to trust, regulation and human care. Each note pairs a company's words with the figure that Anthropic reported. Claude Platform is Anthropic's API offering for building products and agents, and Claude Code is its coding product.

**Allianz (insurance, EMEA, Claude Platform).** "Anthropic's focus on safety and transparency complements our strong dedication to customer excellence and stakeholder trust." Allianz called the partnership a decisive step to address critical AI challenges in insurance. Its company-wide deployment saw 90% week-over-week growth, with rapid global adoption.

**Moody's (financial services, North America, Claude Platform).** "As AI becomes the interface for decisions, trust becomes the standard." Moody's added that its decision-grade connected intelligence is key to unlocking AI for high-stakes credit and compliance decision-making. Claude-built agents brought credit memo prep down to 2 minutes from 40 hours, or 1,200× faster.

**A large life sciences company (Europe, Claude Code).** "Our conversations with Anthropic really guided in the ways we can securely use Claude for planning, for strategic tasks, for code generation." The company noted that it works in a highly regulated industry. Clinical study documentation that took 10 weeks fell to 10 minutes, which Anthropic labelled 1000x.

**A large transportation company (North America, Claude Platform).** "Through using Claude, we’ve saved millions, which we have reinvested in upskilling our customer support agents." It said that agents now focus on more complex issues requiring human care. Customer support time dropped 87%, and teams were 30% more accurate.